"Agentic coding is straining CI. Here's how we scaled test impact analysis at Anthropic" is an article by Sachin Malhotra that Anthropic published on September 14, 2026. It reports that the company's volume of CI (continuous integration) jobs rose 25x over six months. Its subject is Anthropic's test selection service, which picks the tests that run on each code change, and it recounts how that service was patched three times before the team reached a sustainable redesign.